If users can't turn on fast mode for a model that the administrator marked in Claude Desktop on third-party (3P) 20.10192.0 or later, the model list is a good place to look. One cause is a dated ID: an entry ending in `-YYYYMMDD` is not eligible. Another is partial marking, where the same Claude model appears more than once in `inferenceModels` and only some entries are flagged, which disables the option for each of them. The fix for partial marking is to set `supportsFastMode` to `true` on all entries for that model.